A systems administrator at a university research lab needs to reject one graduate student's bid for a larger spending cap, and he wants a single terminal command instead of a whole program. The Claude API's Deny Spend Limit Increase Request endpoint can be called with curl. He puts the request's ID in `SPEND_LIMIT_INCREASE_REQUEST_ID` and his key in `ANTHROPIC_API_KEY`, then runs:

```bash
curl https://api.anthropic.com/v1/organizations/spend_limit_increase_requests/$SPEND_LIMIT_INCREASE_REQUEST_ID/deny \
    -H 'Content-Type: application/json' \
    -H 'anthropic-version: 2026-10-21' \
    -H "Authorization: Bearer $ANTHROPIC_API_KEY" \
    -d '{}'
```

The key travels as a bearer token in the `Authorization` header, and the JSON body is empty. For this endpoint the `anthropic-version` header is optional. With the empty body, Anthropic emails the student about the denial, since `suppress_notification` was not set.